**Modeling the reply in a typed client**

Lucía is writing a typed client and wants a mock reply for her unit tests of the code that checks a telemetry destination. She had guessed at a flat shape with a true-or-false field, and her parser broke on the first real call.

The Claude API's Test a Telemetry Destination endpoint (beta), `POST /v1/organizations/telemetry_destinations/{destination_id}/test`, returns a `BetaTelemetryDestinationTestResponse` object. It has two fields: `type`, whose value is `"telemetry_destination_test"`, and `result`, which describes how the test went. A successful response makes a good fixture:

```json
{
  "result": {
    "type": "success"
  },
  "type": "telemetry_destination_test"
}
```

Her parser must keep the two `type` fields apart. The outer one labels the object, while `result.type` carries the outcome, either `success` or `failure`. A `failure` result gives the reason in `error`, and both outcomes arrive with HTTP 200.